Amara, a support-operations specialist, has written a step-by-step procedure for her company's shopping assistant and asks how to package it. Her first draft lists a dozen example customer phrases at the top so the model will know when to use it.

In the reference agents of anthropics/commerce-agents, such a procedure is a skill: a directory holding a file named `SKILL.md`. The file opens with frontmatter containing two fields, `name` and `description`, and the body follows. The function `parse_skill_md` in `commerce_common/skills.py` parses it. The description names the request class, meaning the kind of request the skill handles, and it carries no sample utterances. Amara deletes her list of example phrases, writes a description that states the class of request, and moves her steps into the body below the frontmatter.